**I've been hunting for the JSON-RPC error code for "digest mismatch" in skills over MCP and can't find one. What am I supposed to catch?**

There's no code to catch. In the MCP Skills extension (`io.modelcontextprotocol/skills`), a digest, size, frontmatter or manifest mismatch is a host-side condition and not a protocol error. The host discovers it when it verifies the content returned by `resources/read` against the skill entry it retained.

The handling is to reject the content and refresh the skill entry, which is done with `skills/get`. If the refresh reveals a changed, added or removed file, persisted approval is revoked and must be obtained again. The JSON-RPC codes cover other cases: `-32602` for an unknown skill or file or an invalid directory URI, and `-32603` for an internal server failure.